**Questions and answers: attribution and tracking in Adspirer Marketing Analytics & Attribution**

*What does the plugin offer for attribution?*
Adspirer Marketing Analytics & Attribution, a read-only analytics plugin in the Claude marketplace, gives multi-touch attribution context across a user's paid channels. Multi-touch attribution looks at the several ad contacts behind a conversion instead of crediting a single one.

*Where do competitors come in?*
Competitor ad research is shown beside the user's own creatives. The listing presents it together with attribution and funnel analysis and states their purpose as "so you can see where budget is being over- and under-credited."

*In what order is the conversion funnel examined?*
The listing gives four stages. Tracking comes first, traffic second, conversion third and spend last.

*What happens when a stage has a fault?*
In the listing's words, the diagnosis "stops at the first broken step instead of guessing." If tracking is sound but traffic is broken, for instance, the diagnosis halts at traffic and goes no further into conversion or spend.

*Can tracking be checked in more detail?*
Yes, through conversion-tracking audits. An audit covers Google Analytics (GA4), Google Tag Manager, the Meta Pixel and Conversions API, and the conversion actions of each platform. It verifies two things about them: that they are firing, and that they are configured correctly.

*Why audit before moving money?*
The listing places the audit "before you make budget decisions on numbers that are wrong." Its purpose is to confirm the measurement setup so that a budget choice does not rest on faulty conversion data.